An agronomy startup runs a crop-rotation planner on Google Cloud. Quick questions should go to one model and season-long plans to another, and both paths set their own token allowance for reasoning. The developer needs two models on which that setting isn't flagged as deprecated.

Extended thinking is the feature, enabled on the Messages API with `thinking.type: "enabled"` and `budget_tokens`. Claude Opus 4.5 and Claude Haiku 4.5 both have it available on Claude Models on Google Cloud, whether Anthropic managed or Google managed. The same pair is available on Amazon Bedrock (bedrock-runtime), Claude Platform on AWS and Microsoft Foundry hosted on Anthropic.

For sizing, start near 1,024 tokens for short tasks and at 16,000 or more for complex ones, keeping the budget under `max_tokens`. Reading `usage.output_tokens_details.thinking_tokens` shows how much was actually used.